A task description that explicitly calls for searching the web or fetching pages justifies giving a Claude Managed Agents agent web tools; a vague "help with anything" brief does not. For the vague brief, leave them off and explain to the user how to enable them. For the explicit one, edit the TypeScript agent definition: in the `agent_toolset_20260401` item, find the `configs` entries named `web_search` and `web_fetch` and set `enabled` to `true`, as in `{ name: "web_search", enabled: true }`.